**Token lifetime, reach and storage in Zoom OAuth**

An app that calls Zoom's APIs presents an access token as a Bearer token. The Zoom plugin's OAuth flows guide, found in Anthropic's knowledge-work-plugins repository, compares how tokens behave in Zoom's four OAuth 2.0 flows: Server-to-Server (S2S) OAuth, User OAuth, Device Flow and Chatbot.

On one point the flows agree. The access token lifetime is 1 hour in each of the four.

They differ in what else is issued. User OAuth and Device Flow provide a refresh token, and the guide gives its lifetime as about 90 days, qualified with the word "commonly". S2S OAuth and the Chatbot flow provide no refresh token. In those two flows the app requests a new token when the current one has expired.

The same pairing holds for the reach of a token. S2S OAuth and the Chatbot flow give access that is account-wide. User OAuth and Device Flow give access per user.

Token storage divides along that line too. The guide lists Redis, described as ephemeral, for S2S OAuth and Chatbot tokens, and a database, described as persistent, for User OAuth and Device Flow tokens.

Two profiles emerge from the comparison. In the first, shared by S2S OAuth and Chatbot, a 1-hour account-wide token has no refresh token and is held in ephemeral Redis storage. In the second, shared by User OAuth and Device Flow, a 1-hour per-user token comes with a refresh token that commonly lasts about 90 days, and the tokens are held in a persistent database.